**`tool_result` placement and `json.dumps` in Python**

A `tool_result` block belongs inside the `content` array of a message whose role is `"user"` when tool output is returned through the Claude Messages API. Anthropic's tool use tutorial fills the block's own `content` field by serializing a Python dict with `json.dumps(result)`. Below, `tool_use` is the block in which Claude requested the tool.

```python
import json

result = {"event_id": "evt_123", "status": "created"}

message = {
    "role": "user",
    "content": [
        {
            "type": "tool_result",
            "tool_use_id": tool_use.id,
            "content": json.dumps(result),
        }
    ],
}
```